# Worked example: returning hourly forecasts from an MCP tool

A weather tool on a Model Context Protocol (MCP) server produces a list of hourly forecasts. The data goes into `structuredContent`, the part of a tool result that holds structured data.

**The old constraint.** Before proposal SEP-2106 (created 2026-01-06), `structuredContent` was typed as `{ [key: string]: unknown }`, an object with string keys. A list could not sit at the top level, so the developer had to invent a container for it:

```json
{
  "forecasts": [
    { "hour": "09:00", "temp": 68, "conditions": "sunny" }
  ]
}
```

The proposal raised three objections to this rule. It nested responses more deeply than necessary, it clashed with common REST API patterns, and it kept a schema from validating an array response directly.

**The schema under SEP-2106.** The `outputSchema` field, which describes a tool's output, accepts any valid JSON Schema 2020-12 object and does not need `type: "object"`. It can therefore describe the list itself:

```json
{
  "type": "array",
  "items": {
    "type": "object",
    "properties": {
      "hour": { "type": "string" },
      "temp": { "type": "integer" },
      "conditions": { "type": "string" }
    }
  }
}
```

**The result.** Since `structuredContent` may now be any JSON value that `outputSchema` validates, the tool returns the array with no wrapper:

```json
[
  { "hour": "09:00", "temp": 68, "conditions": "sunny" },
  { "hour": "10:00", "temp": 72, "conditions": "partly cloudy" },
  { "hour": "11:00", "temp": 75, "conditions": "cloudy" }
]
```

The same freedom covers outputs that are primitives or complex compositions, provided that the schema validates them. SEP-2106 is Final and records the accepted design only, so the current MCP specification and its changelog decide what is required today.